`POST /v1/organizations/users/{user_id}`, the role-update endpoint of the Claude Enterprise Admin API, returns 400 in several cases. It rejects a change to any member who currently holds an administrative role (`owner`, `membership_admin`, or `primary_owner`), and it rejects an attempt to assign one of those roles. Administrative roles are managed in claude.ai organization settings. The endpoint also answers 400 when the organization's identity provider manages roles, which is the case with advanced SSO or advanced SCIM provisioning.